A Discovery call, as defined in the call-types guide of the Common Room plugin's call-prep skill, has this goal: "Understand the prospect's pain, context, and fit." Preparation starts by identifying which signals triggered the meeting and writing open-ended questions tied to those signals. The guide also asks for a hypothesis about the prospect's primary use case, formed from Spark persona and activity data. Spark is one of the research sources that the Common Room plugin draws on.